A technical writer drafts a table of fields for data that will pass between two automated steps. Both engineers approve it, yet each pictures a different structure, and nobody notices from the table.

The README for handoff contracts in the Claude for Manufacturing plugin, part of anthropics/claude-plugins-official, sets out what a new contract must contain. A handoff contract defines what one skill emits and another consumes. Every field gets a type, a source and a missing behavior, which is what the consumer does when that field is absent: Required, Degrades or Optional. The contract also includes a worked example. According to the README, the example "is what makes a shape mismatch obvious to a reader, which a field table alone does not." The writer's table would need those three attributes per field and a filled-in example beside it.